Holding an Enterprise Admin API key does not open up every part of the Claude Admin API. An administrator of a Claude Enterprise (claude.ai) organization who wants to script anything involving workspaces, API keys or rate limits will find those endpoints unavailable. The organization type that can use them is Claude Console, also called Claude Platform, which authenticates with different Admin API keys.